**Someone on my team left a half-finished storage entry marked "Needs setup" in the Claude Console. Can I get rid of it without touching the API?**

Yes. Under **Storage destinations**, open the row menu for that entry and select **Delete**. A storage destination is the Claude Console's record of a bucket registered for customer-owned storage, a part of Enterprise Frontier Safeguards (beta), and you can delete one that shows either **Needs setup** or **Ready**.

The Google Cloud Storage bucket and Anthropic's grants remain in your project after the delete. Once a workspace has been saved or created with the bucket selected, its storage destination can no longer be deleted.